**Zoom API: sign-in history and operation logs. Which paths?**

For sign-in and sign-out activity, the Zoom Meetings API uses `GET /report/activities`, operation ID `reportSignInSignOutActivities`. Operation logs come from `GET /report/operationlogs`, operation ID `reportOperationLogs`; note that "operationlogs" has no underscore. Two related reports sit beside them in the Reports tag: `GET /report/meeting_activities` gets a meeting activities report (`reportMeetingactivitylogs`), and `GET /report/remote_support` gets the remote support report (`Getremotesupportreport`). These paths and IDs are the ones listed in the Meetings reference of the Zoom plugin for Claude in anthropics/knowledge-work-plugins, relative to `https://api.zoom.us/v2`.